**Q: I use Claude Code in VS Code on Windows, connected to WSL. That's Linux, so `Ctrl+Esc` should jump to Claude's prompt box?**

Use the Windows shortcuts instead. In the Claude Code VS Code extension, a Windows window connected to WSL, an SSH host or a dev container uses `Alt+Y` and `Shift+Alt+Y`, which require extension version 2.1.335 or later.

| Command | Mac | Windows | Linux |
| :- | :- | :- | :- |
| **Focus Input** | `Cmd+Esc` | `Alt+Y` | `Ctrl+Esc` |
| **Open in New Tab** | `Cmd+Shift+Esc` | `Shift+Alt+Y` | `Ctrl+Shift+Esc` |

**Focus Input** toggles focus between the editor and Claude. **Open in New Tab** opens a new conversation as an editor tab.